**Pacing a team against a known target**

If you already know how long a multi-agent Claude team should take, say 600 seconds, put that figure next to the elapsed time on the team's shared clock so the lead and helpers can pace their work against it. A time-matters sentence carries no number, so it fits the case where you have no target. The Claude Cookbook's latency multi-agent notebook, which uses `claude-fable-5-1` by default, calls the number-on-the-clock approach a latency budget. It suits longer tasks better than brief ones, and its effect may vary on Claude Opus 5 and earlier.